A strength-training coach app on `claude-sonnet-5-5` has gone live, and its two developers are deciding what to monitor. Tests covered the flows they thought of, but members keep conversations open for weeks and take paths nobody scripted.

The failure to watch belongs to preserved thinking on the Claude API. When code changes content before a thinking block, the block fails the prefix check, and the request can return a 400 saying the block "is bound to a different conversation." Log every one of these errors, and handle it in code so the member's conversation carries on: switch that conversation to `"drop_block"` in `thinking.block_binding.prefix_mismatch_behavior`, sent with the `thinking-binding-controls-2026-08-01` beta header, and send once more.

A team that leaves `prefix_mismatch_behavior` unset instead has a different job. It should watch production traffic for failing thinking that reached Claude.